**Undefined values in `availableDisplayModes`**

`availableDisplayModes` has to contain only values that the MCP Apps SDK defines. If the list that an MCP App view passes to the `App` constructor includes any other value, such as `sidebar`, the view (the rendered instance of the app's UI in Claude) doesn't start. The mode that Claude reports for the side panel is `fullscreen`. This second argument stops the view from starting:

```ts
{ availableDisplayModes: ["inline", "sidebar"] }
```